A code-review setup on the Claude API might use a restricted container and a place to record notes between runs. For the container, an environment file sets `name`, `description` and `config: {type: cloud, networking: {type: limited, allow_package_managers: true}}`. For the notes, two keys make up a memory store:

```yaml
name: Review notes
description: Recurring issues and house-style decisions the reviewer has recorded between runs.
```

Save them as `environments/cloud.yaml` and `memory_stores/review-notes.yaml`, then create both with `ant apply` (`ant` CLI 1.30.0 or later).